Suppose an agent loop on the Messages API sends only its new messages each turn, then pauses for ten minutes. Under the rules published November 2, 2026, the conversation that the server was holding would already have expired, since expiry came 5 minutes after the last request. Deletion followed no later than 1 hour after last use. These limits applied to message threads, a beta feature enabled with the `message-threads-2026-08-12` beta header.